**Q: Can a tool result name another tool in a structured way, rather than in free text?**

It can, with a tool reference block. The Claude Messages API lets you include a block with `type: "tool_reference"` in the `content` array of a `tool_result`. The block has a `tool_name` and an optional `cache_control`.

```json
{
  "type": "tool_result",
  "tool_use_id": "abc_123",
  "content": [{"type": "tool_reference", "tool_name": "get_weather"}]
}
```

The `tool_name` is 1 to 256 characters long and must match `^[a-zA-Z0-9_-]{1,256}$`. That pattern allows letters, digits, underscores and hyphens, so a name containing a space or a dot doesn't fit. The field is called `tool_name` here, not `name` as on a `tool_use` block.